Branding a Zoom webinar uses APIs that get the session branding, create, update or delete name tags, upload or delete wallpaper, and upload, delete or set the default virtual background. For a sub account's user webinars, these share a classic OAuth scope with five poll operations (create, get, list, update, delete), three survey operations (get, update, delete) and three live stream operations (get details, update the stream, update its status). The Zoom plugin for Claude in anthropics/knowledge-work-plugins identifies that scope as `webinar:master`.